Before a release, security engineer Kwame wants Claude Code to comb through a web service for vulnerabilities while he is away from his desk. He is tempted to turn reasoning all the way up and tell the whole team to leave it there for everything.

The top effort level, `max`, fits the first half of that plan. Effort levels trade token spend against capability, and `max` is meant for hard problems you want Claude to work through without you, such as finding security vulnerabilities. Kwame can run:

```
/effort max
```

Picked in a session, `max` applies to that session only.

The team-wide half needs caution. `max` may show diminishing returns and is prone to overthinking, so Kwame should test it on the team's real tasks before adopting it broadly.